**Test setup** is the Claude Console check for customer-owned storage on Amazon S3 under Enterprise Frontier Safeguards (EFS), a beta feature. Anthropic has seen it pass only with the account-wide AWS organization policy exception. A narrower exception that allows Anthropic's two calls, `sts:AssumeRole` and `sts:SetSourceIdentity`, should be enough, but no passing test has been seen with one.